**Q: Windows user here. What happens if a live config update to srt has different file permissions than I started with? Does it warn me, reject the line, or what?**

The line is not rejected, and you only see a message with `SRT_DEBUG`. On Windows, the Anthropic Sandbox Runtime (srt) notices when a line sent over `--control-fd`, its channel for runtime config updates, has a file-access set that differs from the one applied at startup. That set means `filesystem.*` together with `credentials.files`.

srt mentions the difference only under `SRT_DEBUG`, and the set applied at startup stays in force, because the ACL (access control list) grant is session-wide. The rest of the line is still applied as usual, so changes to the network lists take effect.